**A review finding that keeps coming back as open**

Ingrid maintains an open-source library. An automated reviewer flagged a line in her pull request, she replied "fixed in the next commit", and the following review still counted the issue as outstanding.

Code Review keeps a still-open findings list in its follow-up reviews, and a reply alone does not take a finding off it. The Claude Code 2.1.268 release notes (September 10, 2026) added a note under that list explaining the rule: resolving a finding's thread, not just replying to it, stops later reviews from counting the finding as open.

Ingrid's fix is to resolve the thread attached to the finding. She can still leave her reply for other contributors to read, but the resolution is the step that later Code Review runs go by.